**Support resources for Claude API users**

The Claude API, Anthropic's programmatic interface to Claude, is backed by three main support and assistance resources that Anthropic currently maintains for its users. An API user who also needs to contact the Support team directly can do that from the Claude Help Center or from a Claude Console account.